**Q: We have four organizations in Claude for Government. Can one admin API key pull Analytics API usage for all of them?**

Not a key from the organization admin portal. Such a key reads Analytics API data (token usage and estimated cost) only for its own organization. To cover four organizations this way, create a key in each one.

The other route is a tenant usage key, which a tenant administrator can create. It reads usage across organizations, with two limits: it works by whole UTC days, and it doesn't include members. If daily usage across the organizations is what you want, ask your tenant administrator for that key. If you need hourly rows or per-member figures, use the four organization keys.